**Q: In Claude chat I can click part of a chart and Claude digs deeper. In Cowork that click doesn't send anything to Claude. Bug?**

It isn't a bug; the two surfaces differ here. In chat, clicking inside a custom visual (one of the beta inline charts or diagrams that Claude builds on web and desktop) sends a follow-up prompt to Claude, for example "drill into Q3." That click-to-follow-up shortcut isn't available in Cowork yet. You can still ask the same thing in a Cowork session by typing the follow-up question yourself, so entering "drill into Q3" as a message takes the place of the click.